**Getting queued messages to Claude without waiting for the turn to end**

A Claude Code user who has lined up several messages while Claude is busy may want them delivered immediately. Version 2.1.275 (September 17, 2026) made that possible with one keypress: ctrl+enter, or the sequence ctrl+x ctrl+s. The cost was that the current turn got interrupted, and the whole queue went out together. Until the model received them, both queued and sent messages appeared gray. This shortcut was introduced as the send-now key.